**Managing Files.com users, groups and permissions from Claude**

Eight listed tools deal with users, groups and permissions on a Files.com site. Three are named for creating (`Create_User`, `Create_Group`, `Create_Permission`), three for deleting (`Delete_User`, `Delete_Group`, `Delete_Permission`), and two for finding (`Find_User`, `Find_Group`). They are part of the tool set of the Files.com MCP connector, the Claude marketplace integration that makes a user's Files.com site available in Claude.